**`"cache_control": true` is what I was about to send to Claude. Right value? And can I ask for 60 minutes?**

Use an object instead of a boolean. For prompt caching on the Claude Messages API, the value is:

```json
"cache_control": {"type": "ephemeral"}
```

A 1-hour TTL (time to live, the cache entry's lifetime) comes from a second key in that same object. The `type` stays `ephemeral`, and `ttl` is the string `"1h"`:

```json
"cache_control": {"type": "ephemeral", "ttl": "1h"}
```

Attach the object to the last block of your prompt's stable prefix, such as a large shared text block in `system`. After sending the request, the response fields `usage.cache_creation_input_tokens` and `usage.cache_read_input_tokens` let you verify cache hits.